Marcus is a consultant who writes administration tooling for several clients. He built a script that removes stale access groups for a large logistics firm, and a small design studio has asked whether the same script can run against its own organization.

The answer depends on the kind of organization the studio has. The script calls the RBAC Groups API in the Claude API, and that API is limited to Claude Enterprise organizations. The logistics firm is on Claude Enterprise, so requests such as `DELETE /v1/organizations/rbac_groups/{rbac_group_id}` are open to it. If the studio's organization is not a Claude Enterprise organization, the RBAC Groups API is not available to it, and the script does not apply. Marcus asks each new client about this before quoting the work.